A security lead at an insurance firm faces a familiar tension. Staff in many departments want to create their own AI tools, and he wants to see which logins those tools use, what they run and how much they spend. Restricting building to a handful of engineers would be unpopular.

The Claude Marketplace listing for Tines 3B, an enterprise AI platform powered by Claude, says that this restriction isn't required. According to the listing, Tines 3B gives IT and Security teams centralized oversight of four things: credentials, execution, usage and costs. It claims to do so "without limiting who can build." On that account, departments keep building while his team and IT oversee those four areas centrally.